**Q: Slack thread says "try opus first, fall back to sonnet 5.6." One has a version and one doesn't. What do I put in my Claude API code?**

Use `claude-opus-5-6` for the first and `claude-sonnet-5-6` for the second. A bare family name points to the 5.6 release in both cases: "opus" means Claude Opus 5.6, and "sonnet" means Claude Sonnet 5.6. Spelling out the version changes nothing here, because "opus 5.6" and "sonnet 5.6" land on those same two IDs. Had the thread said just "sonnet", your fallback would be identical.

```python
PRIMARY = "claude-opus-5-6"     # "opus" or "opus 5.6"
FALLBACK = "claude-sonnet-5-6"  # "sonnet" or "sonnet 5.6"
```

The short names are how people talk about the models. Your code needs the exact ID string, since an incorrect ID causes an API error.